**A teammate says giving Claude tools from Python means maintaining a JSON schema by hand next to every function. Still true?**

It isn't required. The Anthropic Python SDK supports tool use (also called function calling) and includes helpers for defining and running tools as pure Python functions. Import `beta_tool`, decorate the function, and the decorator builds the tool schema out of two things you already write: the function signature and the docstring.

```python
import json
from anthropic import Anthropic, beta_tool

client = Anthropic()


@beta_tool
def get_order_status(order_id: str) -> str:
    """Get the shipping status of an order.

    Args:
        order_id: The order's identifier, for example, A-1042
    Returns:
        A JSON-encoded string with the order ID and its status.
    """
    return json.dumps({"order_id": order_id, "status": "shipped"})
```

Since `@beta_tool` reads the signature and docstring, those are the places to describe the tool and its arguments.